**Prefix check: dated observations on two more models**

The prefix check asks whether the conversation ahead of a replayed `thinking` block is unchanged. Claude Fable 5.1 runs it, and so do Claude Opus 5.5 and Claude Sonnet 5.5. In observations dated 2026-09-23 for Claude Opus 5.5 and 2026-09-29 for Claude Sonnet 5.5, an edited history produced these results:

| `prefix_mismatch_behavior` | Result |
|---|---|
| `"error"` | 400 |
| `"drop_block"` | `prefix_binding_mismatch` drop |
| unset | `thinking_mismatch_allowed` entry |